To limit how much content one OpenTelemetry span exported from the Claude API can carry, a telemetry destination (beta) can be given a byte cap of 1 or more. The cap cannot exceed the API's own maximum, and a request that goes over it gets an error naming that maximum. If no cap is wanted beyond the API's, send `null` or skip the field at creation. The setting is `max_content_bytes` inside `traces`.